# Choosing between `stream()`, `create({ stream: true })` and `parse()` in the Anthropic TypeScript SDK

Three calls in the Anthropic TypeScript SDK cover three different ways of receiving a reply from Claude.

**You want live output and also the assembled message.** Call `anthropic.messages.stream({ … }, options?)`. It returns a `MessageStream`, an object that emits events, has an async iterator, and carries helper methods that accumulate stream events into a convenient shape such as a full message.

**You want raw chunks and a smaller memory footprint.** Call `anthropic.messages.create({ stream: true, … })`. The result is an async iterable of the chunks in the stream. It uses less memory, most notably because it does not accumulate a message object for you, so any assembly is left to your code.

**You want JSON parsed into a known shape.** The SDK has helpers for parsing structured JSON outputs, and they accept JSON Schema, Zod, or any library that implements Standard Schema. Standard Schema support is currently under the beta namespace. With Zod, pass `zodOutputFormat(schema)` as `output_config.format` to `client.messages.parse()` and read `parsed_output` on the returned message.

| Need | Call | What comes back |
|---|---|---|
| Events plus accumulation | `messages.stream()` | `MessageStream` |
| Lower memory use | `messages.create({ stream: true })` | Async iterable of chunks |
| Parsed JSON | `messages.parse()` | Message with `parsed_output` |

Cancellation is available once a response is streaming. Leaving a `for await` loop with `break` cancels the stream. A `MessageStream` also has `stream.abort()`, which is equivalent to `stream.controller.abort()` and aborts any in-flight network requests as well.